`ConfigChange` hooks in Claude Code normally run when a configuration file changes during a session, but they skip some changes made from inside that session. Rules and settings that you save with **Yes, and don't ask again**, `/permissions`, or `/model` take effect in the session where you saved them without triggering the hooks. The skip is limited to that one session: any other open session that loads the same file does run its `ConfigChange` hooks.